Test logs at a car rental company show a front-desk employee's Claude session retiring a vehicle from the fleet. That tool was meant for fleet managers, and the developer goes looking for where the limit should be enforced.

The company reaches its fleet server through an MCP tunnel in Claude Enterprise. In that setup, a proxy inside the company's network forwards requests along a route to an MCP (Model Context Protocol) server, and Claude can call a route on behalf of any member of the organization. The front-desk call was therefore possible as soon as the route existed.

Limiting who uses the server means restricting access on that server. The developer should require OAuth there, since the tunnel doesn't authenticate to MCP servers, and have the fleet server refuse anyone who isn't a fleet manager.